**What the IAM reference for the Anthropic managed offering covers**

The reference titled "IAM permissions for Claude Models on Google Cloud (Anthropic managed)" is a lookup page for three things: permissions, roles, and audit log types. It applies to the offering in which Anthropic operates the Claude API for a Google Cloud project, and its address is https://platform.claude.com/docs/en/api/claude-models-on-google-cloud-anthropic-managed-iam-permissions. The IAM roles that grant access to that offering are `roles/claude.admin`, `roles/claude.user`, and `roles/claude.viewer`. Access to Claude Models on Google Cloud (Google managed) is granted separately, through Agent Platform IAM roles.